`/mcp` in Claude Code lists a claude.ai connector as hidden when a server you added directly in Claude Code points at the same URL. A connector is a Model Context Protocol (MCP) server added in claude.ai, and in a duplicate like this the server configured in Claude Code takes precedence. If the connector is the one you want, the `/mcp` listing explains how to remove the duplicate entry.